You can build a Claude Code theme interactively and watch a live preview while choosing which color tokens (named interface colors like `claude` or `error`) to override. The process has two steps: name the theme, then select the individual tokens to change. Start it by running `/theme` and choosing **New custom theme…**, the last item listed. For later changes, the shortcut is `Ctrl+E` with the custom theme highlighted.